**Q: Our team is really good at email, so I figure `/campaign-plan` in Anthropic's marketing plugin will just lean on what we know best. Is that how it picks channels?**

That isn't its rule. The campaign-plan skill says to select channels based on where your audience is, not where you are most comfortable. It weighs five criteria: where the target audience spends time; which buying stage you are targeting, since awareness channels differ from conversion channels; your budget, because paid channels require spend while owned and earned channels require time; the content assets you already have or can produce; and what has worked in the past, drawing on historical data if it is available.